A sales rep runs her whole life from Google Calendar. With a five-day trip plan finished in Claude, she starts retyping each museum visit and dinner as a separate appointment, copying addresses one at a time. Claude can take over, because it can create event entries directly in a user's calendar. She continues the conversation where the itinerary was built and writes: "Add all activities from my itinerary to my Google Calendar with location details and event notes." The itinerary's ideas become calendar events with realistic timing, and the prompt asks for each place's location and notes to come along, so the trip sits in the schedule she already checks.